**Claude for Teachers**

Claude for Teachers is an Enterprise offering available to U.S. K-12 schools and districts. For qualifying organizations it is free through July 30, 2028. The offering includes premium Claude capabilities such as teaching skills grounded in learning science and a direct connection to academic standards in all 50 states.